**"Premium" isn't in the Tier dropdown on our Claude Team plan. Bug?**

It's expected if your plan has no Premium seats. The Tier dropdown in Organization settings > Members lists only the seat types your organization already owns, so with zero Premium seats the option stays hidden. To make it appear, an Owner or Primary Owner has to buy at least one Premium seat first: in Organization settings > Organization and access, click "Manage" under "Total seats," then "Add or change seats," add a Premium seat with "+" and complete the purchase. Once the plan includes one, "Premium" can be selected from the dropdown.